`Remote Control could not verify the signed-in account — run /remote-control to reconnect` is a Claude Code message about Remote Control, the feature that lets claude.ai/code or the Claude mobile app continue a session running on your machine. It is related to `Previous session is unavailable — run /remote-control to start a new one`, and the two share one fix. Run the command below in Claude Code, which starts a new Remote Control session under the current login:

```text
/remote-control
```